A construction-software team is removing Claude from the Slack channel of a finished project. Deletion protection is already off, but the Terraform removal comes back with the error code `slack_channel_enabled`. The developer is puzzled, since the resource never set `enabled` at all.

The Claude Tag API (beta, Claude Enterprise organizations only) returns `slack_channel_enabled` when it refuses to remove a channel because Claude is on there. A channel without a stored value inherits one, and Claude is on when no settings level sets `enabled`.

To see the real state, read `settings.enabled` from the `anthropic_beta_claude_tag_slack_channel` data source with this argument, which returns the settings that apply after inheritance instead of the stored ones:

```hcl
include_inherited = true
```

If Claude is on, apply `enabled = false` in the channel resource's settings first, then run the removal. Under a restricted compliance configuration, removal works while Claude is on, so leave `enabled` alone.